A tool that copies its key unchanged from the environment into an outgoing request is the kind that works with hidden secrets in Claude Managed Agents (beta). A tool that first inspects the key may not: inside the sandbox it finds only an opaque placeholder, and a startup format check might refuse it. The genuine value enters the request at egress. This is the `environment_variable` vault credential, and it further requires that the key be sent in a request part enabled by the credential's `injection_location`.